A result that looked like a possible fault in the evaluation turned out to be genuine at Balyasny Asset Management. A set of economics problems had never been completed successfully by any model the firm tested, so a success represented a material step change. Before accepting it, the firm repeated the run, made an independent check of the task and scoring logic, and went over the outcome with Anthropic. Charlie Flanagan, the Chief AI Officer, said in September 2026 that the model responsible was Claude Fable 5.